**Save plugin and Using Claude**

**Save plugin** is a button on the card of a design system that Claude delivers as one file, in Claude Desktop on third-party (3P) 20.10192.0 or later. Clicking it adds the design system, Claude's set of brand files for designs and decks, under **Settings > Design systems** on the computer. When the card lacks the button, the user adds the folder instead. **Using Claude** is a starting point in the same versions, found at **Settings > Design systems > New design system**. Both are unavailable where an administrator sets `userPluginUploadsEnabled` to `false`.